A freelance developer has wired a client's booking app to receive a notice from Zoom whenever a meeting starts or ends. The client asks how long Zoom will keep those notices for later billing questions.

These notices are webhook events, and the Zoom plugin's Minutes Calculation for Billing guide gives them no retention period. Its data-retention table says only "Store your own", meaning the developer keeps the event data. The guide's Meeting SDK example writes each `meeting.ended` payload to a database for billing:

```javascript
async function handleMeetingEnded(payload) {
  const { object } = payload;
  
  await db.meetings.insert({
    meetingId: object.id,
    uuid: object.uuid,
    topic: object.topic,
    hostId: object.host_id,
    startTime: object.start_time,
    endTime: object.end_time,
    durationMinutes: object.duration,
    participantCount: object.participant_count
  });
}
```

The freelancer's answer to the client is that the history lives in the app's own database, saved as events arrive.